Pensive aims to build an AI Teaching Assistant (AI TA) that supports a team of human TAs and advances students' critical thinking skills. Co-founder Yoonseok Yang said, "We wanted to become an AI TA endorsed by institutions and loved by educators rather than being viewed as a cheating tool." According to Anthropic's case study on the Claude-powered product, this approach led to partnerships with instructors at Columbia University, Harvey Mudd and UC Berkeley, which is Yang's alma mater.